**Letting Claude call a logistics firm's internal APIs without handing over a key**

Priya runs IT for a freight company. Her team deployed a service that checks tokens in front of the shipment APIs, and she wants Claude in Slack to use it without a stored password.

Claude Tag calls that service a gateway: it verifies Claude's signed identity token and forwards requests with the company's own credentials. Registering one requires an organization Owner or an admin with full Claude Tag management permission.

Priya opens the **Federated agent access** page under **Claude Tag** in admin settings and clicks **Connect a gateway** in the **Gateways** section. In **Gateway address** she enters the host only, in lowercase, starting with `https://`:

```text
https://gateway.example.com
```

That address becomes the identity token's audience, so her gateway must be configured to expect it.